**Viewing a file that Claude links in its reply**

When Claude's reply in the Code tab of Claude Desktop contains a link to a file, such as an HTML report, clicking the link can display it without leaving the app. Working over SSH or in WSL, an HTML link yields a preview. Locally, the same click works for three kinds of file: HTML pages, PDFs, and videos. In each case the content appears in the Browser pane.